**Eighteen minus seven minus three: the remaining beta block variants in C#**

Subtracting the seven non-MCP tool-result variants and the three MCP variants from the 18 possibilities in a beta Claude reply leaves eight. Two concern reasoning (`Thinking`, `RedactedThinking`), two concern tool calls (`ToolUse`, `ServerToolUse`), and four stand alone (`Text`, `ContainerUpload`, `Compaction`, `Fallback`). In the Anthropic C# SDK each of the eight is a suffix for a `TryPick*` method, which narrows the union type `BetaContentBlock` found in `BetaMessage.Content` to that variant.